**Q: Python, manual loop, server-side tools. Show me bounded handling for paused Claude API turns?**

This pattern resumes a `pause_turn` response (the server-side tool loop hit its iteration limit) at most five times and raises if the turn is still unfinished. The cap prevents infinite loops. Place it right after every request, ahead of other `stop_reason` checks.

```python
for _ in range(5):
    if response.stop_reason != "pause_turn":
        break
    messages.append({"role": "assistant", "content": response.content})
    # once a response has a container, also pass container=<last container.id>
    response = client.messages.create(
        model="claude-opus-5-6", max_tokens=16000, messages=messages, tools=tools
    )
if response.stop_reason == "pause_turn":
    raise RuntimeError("giving up: turn still paused after 5 resumes")
```

Each pass appends the paused content unchanged and adds no user message. The final check matters because the loop can finish all five passes with the response still paused.